**Which image fix to try first**

A field-inspection assistant accumulates photos and rendered diagrams. On a Claude API model with preserved thinking, such as Claude Haiku 5.5 or Opus 5.5+, rewriting earlier turns costs the reasoning after them, so the cheapest answer is to make every image affordable to keep. Next best is placing tool-made images where the server can clear them. Stripping images in the client comes last, has to be deterministic with headroom, and breaks reasoning at each crossing. By name, these are downscaling at ingestion (the lossless one), images in `tool_result`, and the client-side cap. A `file_id` only stabilizes bytes.